# Reference card: models and platforms for Claude structured outputs

Twenty Claude models support structured outputs, the Claude Platform feature that holds a response to a JSON schema sent with the request. The table groups their model IDs by family.

| Family | Count | Model IDs with structured outputs |
|---|---|---|
| Fable | 3 | `claude-fable-5-2`, `claude-fable-5-1`, `claude-fable-5` |
| Mythos | 4 | `claude-mythos-5-2`, `claude-mythos-5-1`, `claude-mythos-5`, `claude-mythos-preview` |
| Opus | 7 | `claude-opus-5-6`, `claude-opus-5-5`, `claude-opus-5`, `claude-opus-4-8`, `claude-opus-4-7`, `claude-opus-4-6`, `claude-opus-4-5-20251101` |
| Sonnet | 4 | `claude-sonnet-5-6`, `claude-sonnet-5-5`, `claude-sonnet-5`, `claude-sonnet-4-6` |
| Haiku | 2 | `claude-haiku-5-5`, `claude-haiku-4-5-20251001` |

Two of these IDs end in a date suffix and are easy to mistype: `claude-opus-4-5-20251101` among the Opus models and `claude-haiku-4-5-20251001` among the Haiku models. The Mythos group is the only one with a preview ID, `claude-mythos-preview`. In the Sonnet family, one supported ID comes from the 4.x line, `claude-sonnet-4-6`, while Opus contributes four.

## Release status by platform

The feature as a whole is stable, and it carries that same status on each of seven platforms:

- Claude API
- Claude Platform on AWS
- Amazon Bedrock
- Amazon Bedrock (bedrock-runtime)
- Claude Models on Google Cloud (Anthropic managed)
- Claude Models on Google Cloud (Google managed)
- Microsoft Foundry

Amazon Bedrock appears twice because bedrock-runtime is listed separately, and Google Cloud appears twice because the Anthropic managed and Google managed offerings each have an entry. None of the seven has structured outputs in beta.